Enforcing a new house-style convention in the Anthropic SDK for Java with a custom detekt rule touches five files. The rule class goes in `src/main/kotlin/com/anthropic/detekt/`, the registration in `AnthropicRuleSetProvider.kt`, the default entry in `src/main/resources/config/config.yml`, the enablement in `config/detekt/detekt.yml`, and the test in `AnthropicRulesTest.kt`. The work finishes with a run of `./scripts/detekt-baseline` and a commit of the baseline files it updates. This is the procedure for adding a rule to the `anthropic-java-detekt-rules` module of anthropics/anthropic-sdk-java.